**Q: While testing, I figured an Anthropic federation rule could just have its condition set to `true` so it always passes. That's allowed, isn't it?**

It isn't. A constant-true expression such as `true` in `match.condition` is rejected with a 400 error.

The `condition` field is a CEL (Common Expression Language) expression over the claims of the verified JWT, intended for logic that the structural fields in the `match` block can't express; matching non-string claims is one such case. Besides the ban on constant-true expressions, it has two requirements: the expression must evaluate to a boolean, and it may reference only the `claims` variable. Anthropic's Terraform provider shows the field as a read-only string on the `anthropic_federation_rule` data source.